**`call.id not in closed` inside tool code**

`call.id not in closed` is a test that belongs in the custom tool itself, and not only in the event handler, when a Claude Managed Agents session has async tools. `closed` is the client's set of call IDs that already have a result. The handler's loop keeps updating it while the tool runs on a background thread, so the tool should look again ahead of any step that can't be undone. In Python:

```python
def run_custom_tool(call):
    plan = prepare(call)  # your code; reversible work
    if call.id in closed:
        raise RuntimeError("the call already has a result")
    return commit(plan)  # your code; can't be undone
```